The summary table that Claude Code's `claude plugin eval` prints after a suite has seven columns: `CASE`, `WITH`, `W/OUT`, `Δ`, `RUNS`, `COST` and `NOTES`. `WITH` is the score with the plugin loaded, `W/OUT` the score without it, and a positive `Δ` means the plugin raised the score. `COST` is a list-price estimate. `NOTES` draws on the with-arm (the runs with the plugin) and shows the highest-weight failing grader's explanation or the run's error.

```text
CASE        WITH  W/OUT Δ      RUNS COST    NOTES
first-case  1.00  0.33  +0.67  6    $0.61
```